A `policy-only` entry in `managedMcpServers`, which sets a plugin server's tool policy without connecting to anything, is dropped by an older version of Claude Desktop on 3P. That version applies `orgPluginSettings` instead. Until all devices are updated, administrators should keep the same permissions in `orgPluginSettings` and should not deploy a list made only of `policy-only` entries.